Keeping a human between an AI agent and any purchase or store change is built into two places of one reference design. On the operator side, proposed writes are staged and applied only once someone approves them away from the chat. On the customer side, the backend interface simply lacks any way to move money or submit an order. The first rule belongs to the merchant agent and the second to the shopping agent, the pair of agents in the open-source Claude for commerce blueprint.